**`auth.issuers` and the three steps that enable single sign-on**

An entry under `auth.issuers` in the settings file is the middle of three steps that add single sign-on to a self-hosted Claude Managed Agents server:

1. In your OpenID Connect (OIDC) identity provider, register the server as an API with an identifier such as `api://cma-server`, and have clients request tokens for it.
2. List the identity provider as an entry under `auth.issuers`.
3. Restart your servers.

After the restart, callers can authenticate with tokens from that provider.